A regional theater company runs each production as a Claude Enterprise project in the new projects experience, where a project is one ongoing conversation that holds remote sessions. After closing night, its developer wants the workspace removed and the staging notes kept.

The Compliance API handles this in three steps:

1. **Export** what must be kept from three places: the project's sessions, its attachments, and the chats of its owner.
2. **Delete** with Delete project, using a Compliance Access Key that has the `delete:compliance_user_data` scope.
3. **Confirm** the result. A 200 means the project is gone; after any other last response, check with Get project details.

The session list can leave out some older sessions, and the delete can still remove them, so an export built from that list may miss early rehearsal notes. A successful delete is permanent and has no recovery window.